A developer at a fitness coaching startup has finished the account setup for new coaches. Each coach's Zoom user now exists and is active, and the remaining task is to put an intro session under that coach's name and get its links.

In the "User and Meeting Creation Chain" guide of the Zoom plugin for Claude (`anthropics/knowledge-work-plugins`, `partner-built/zoom-plugin`), this is the third and final step. It comes after the user has been created and activated, and it uses the plugin's `zoom-rest-api` skill:

```
POST /users/{userId}/meetings
Returns: meeting_id, join_url, start_url
```

The `{userId}` in the path is the ID of the activated user, so the meeting is created for that coach. The guide lists three returned values, `meeting_id`, `join_url` and `start_url`, which her application can read from the response.